Dmitri is a solo developer about to port his scheduling tool, and his tests mostly reach into internals. He wants an outline of how to get from that suite to something that can fairly compare the old program with the new one.

The Claude Code Migration Kit provides the outline in `prompts/00b-judge-setup.md`. The prompt tells Claude to use a workflow and build a judge, meaning one harness that evaluates the original code and the port on equal terms, in three steps.

First, categorize the existing tests as portable or internal-bound. Second, rewrite the portable ones so they run against both implementations through the external interface. Third, validate the judge against known answers, since the prompt holds that "a judge you haven't tested is a guess." The kit marks this prompt as designed but not yet dogfooded, so Dmitri should debug what it produces.